**Looking up one webhook endpoint by ID in the Claude API**

When the ID of an organization webhook endpoint is known and only that endpoint is wanted, the Claude API can retrieve it directly. Append the ID to the base path `/v1/organizations/webhooks` and issue a `GET` request:

```
GET /v1/organizations/webhooks/{webhook_endpoint_id}
```

The placeholder `{webhook_endpoint_id}` stands for the ID of the endpoint being fetched. This lookup is the Get Organization Webhook Endpoint operation of the organization Webhooks API, which is in beta.